"Stabilize & Assess" is the label that the value-creation-plan skill, in Anthropic's anthropics/financial-services repository, gives to Days 1-30 of its 100-day post-close plan. The phase has five priorities: management alignment and retention, which includes signing employment agreements and setting compensation; quick wins such as pricing, obvious cost cuts and low-hanging fruit; a detailed operational assessment by function; a customer communication plan; and setting up reporting and KPI dashboards.